Two situations leave a Claude Managed Agents tool call waiting on a person: `always_ask`, and `auto` when no determination was made. Someone attached through `ant beta:sessions connect`, from Anthropic's `ant` CLI, sees the normal input line replaced by the question **Allow tool call?**. They can accept with **Yes**, refuse with **No**, or refuse with an explanation by picking **No, and tell the agent why**. The answer reaches the session as a `user.tool_confirmation` event, and the explanation fills its `deny_message`.